Picture this sequence on a message thread (beta, Claude Messages API): a continue request returns `thread_not_found`, your code resends everything in a new thread, and the very next continue request returns `thread_not_found` again. Repeating the cycle would mean a failed request and a full resend on each turn. The better move is to send this conversation without the `thread` field from then on. Spotting the sequence requires remembering how the last reply was obtained, so the Python pattern sets `replayed = previous_id is not None` after a successful create request, where `previous_id` is the last response id, and resets `replayed = False` after a successful continue.